Finding an earlier session from inside agent view, the research-preview Claude Code screen that `claude agents` opens for background sessions, got a dedicated picker in v2.1.212. Its scope followed the place where agent view was launched: it offered the past sessions of that repository. The way to bring the picker up was to type `/resume` on its own, with no argument.